`code` is the tool category for codebase exploration in the breakouts of Anthropic's Python Agent SDK workshop (`anthropics/agent-sdk-workshop`). A tool category is a named group of pre-built tools, and this one holds `list_files`, `read_file` and `search_code`. It is tied to no particular JSON data file and reads from any directory. A breakout enables it in `config.py`.

```python
TOOL_CATEGORIES = ["code"]
```